A Managed Agents session stuck on a tool call after the dispatcher was halted partway through a turn is a known open point of the openshell-policy quickstart in claude-quickstarts. The sandbox gets stopped by `on-work.sh`, and the worker dies before it can shut down by itself. A proposed improvement is to signal `ant` in the sandbox beforehand so that the work item is handed back. Until then, the session may remain parked until someone runs `agentpolicy resume --session`.